**`public_mobile_apps_enabled` and `managed_mobile_apps_enabled`**

Both of these Boolean entries in the Claude Compliance API's effective organization settings (`GET /v1/compliance/organizations/{organization_id}/settings`) map to one admin setting, "Mobile app restriction". `public_mobile_apps_enabled` reports whether the organization allows Claude's mobile apps, such as Claude for iOS and Claude for Android, and it does not apply to Claude for Intune. `managed_mobile_apps_enabled` reports whether Claude for Intune is allowed. A true value there does not mean that the app is set up.